The Claude Code SDK, which Anthropic's Zencoder case study also calls the Claude Agent SDK, is credited in that case study with double-digit productivity gains at Zencoder, a provider of AI agents for software engineering. According to the case study, the gains came from enabling AI-first development on production codebases and not only on prototypes. It describes production code as the place where developers spend most of their time.